File Management is a group of five Zoom Docs API endpoints in `granular-scopes.md`, the OAuth scope reference of the Zoom plugin in Anthropic's knowledge-work-plugins repository. Every one lists two granular scopes, a plain form and a form ending in `:admin`. The plain forms are `docs:write:file` for Create a new file, `docs:update:file` for Modify metadata of a file, `docs:read:file` for Get metadata of a file, `docs:read:list_children` for List all children of a file, and `docs:delete:file` for Delete a file.